# Design note: choosing a tag scheme for Claude Enterprise projects

Project tags let an eligible Claude Enterprise organization report spend by its own codes. A tag names the category (`client_matter`) and a value is the code assigned within it. Nothing changes for users until an Owner creates the first tag, so the scheme can be settled beforehand. Turning the feature off later means contacting the organization's account team.

**Use one tag per dimension.** A project holds up to 16 tags, so `cost_center` and `client_matter` can coexist. Each tag carries a single value per project. A project serving two clients cannot divide its spend between two `client_matter` values, and splitting spend across tags isn't supported either.

**Treat names as permanent.** Neither tags nor values can be renamed.

**Keep values plain.** A value may run to 256 characters and may contain spaces and commas. Values that depend on invisible characters are rejected, which affects combined emoji and some Persian or Sinhala words. Every user in the organization can see tag names and values, so sensitive information does not belong in them.

**Tag before work begins.** Spend counts toward a tag only from when it is added, and earlier spend in that project stays out. Changing a tag later doesn't move history: usage remains under whichever tag the project had at the time. Dates before tags became available to the organization are not a full record.

**Plan validation elsewhere.** People choose the project or tag for their own work, and Claude doesn't check that the work belongs there. "Predefined values only" restricts what users can pick, yet those values are never compared with finance systems.

**Expect reporting, not caps.** Spend limits by tag are not included.